# Decision guide: keeping Claude for M365 skills through a store swap on Windows

Claude for M365 keeps uploaded skills on the device. When a Microsoft 365 update opens the add-in on an empty folder, IT can swap the earlier store back in, and the earlier skills and chats reappear (in a third-party platform deployment, some chats can remain unlisted). That state may not last: a later update can make Office change the folder again, and undoing the swap takes the skills out. Download needed transcripts right away, then choose a way to protect each skill based on what the **Skills** menu shows.

| Situation | What to do |
| - | - |
| The menu offers **Save to claude.ai** | Save every uploaded skill there as soon as the swap is done. |
| No **Save to claude.ai**, and the skill still matches the file you uploaded | Keep the original file and add it again with **Upload skill** after the undo. |
| No **Save to claude.ai**, and Claude drafted the skill or you edited it | Copy its text before the undo. Hover over the skill in the **Skills** menu and click the pencil icon, **Edit skill**. |
| The menu has no **Save to claude.ai**, **Upload skill** or **Edit skill** | Ask IT to keep the folders that the undo moves out of the Office folder. |

The third row is time-sensitive because a drafted or edited skill has no up-to-date file to upload later.

The last row applies when the organization has turned off skill authoring. That can be done, for example, by listing `skills.authoring` in `disabled_features` or on the Office Agents page of the Enterprise Admin Console. With all three actions gone, the moved folders are what remains, so they should not be discarded.